**Pre-filling and `max_tokens` for Claude 3-era models**

Pre-filling, as described in the evaluation set of the Claude Cookbook guide "Retrieval augmented generation" (July 2, 2024), meant placing content in an `assistant` message to guide Claude's response. The same evaluation item named the `max_tokens` parameter as the way to get short responses, since it limits output length. That evaluation set was written for Claude 3-era models, so both statements reflect those models at that date.